**Q: I asked Claude for a well-designed comparison spreadsheet and what I see in the chat looks really plain. Did it skip the formatting?**

You are probably looking at the chat preview, which shows only the basic structure of the spreadsheet. The Excel file that Claude created holds the rest: proper formatting, color-coding that makes the comparison easy to scan, and notes in cells that highlight concerns. Download the file and open it to see the complete comparison. This matters for content as well as appearance, because the in-cell notes point to concerns in the vendor proposals, and you could miss them by judging the spreadsheet from the preview alone.